**`--append-system-prompt` and `--append-system-prompt-file` in Claude Code**

The `--append-system-prompt` flag appends custom text to the end of Claude Code's default system prompt. Its companion, `--append-system-prompt-file`, does the same job but loads the additional text from a file whose path you supply.

```bash
claude --append-system-prompt "Always use TypeScript"
claude --append-system-prompt-file ./extra-rules.txt
```

Both flags extend the default prompt, and they differ only in whether the text comes inline or from a file.